**`OpenTelemetry = false` and `ANTHROPIC_OPEN_TELEMETRY=false`**

`OpenTelemetry = false` is a setting used when initializing the client in the Anthropic C# SDK's Anthropic.Vertex package, and it disables the native OpenTelemetry tracing that version 0.6.0 added on 2026-10-14:

```csharp
OpenTelemetry = false
```

`ANTHROPIC_OPEN_TELEMETRY=false` is the environment variable alternative, and it also disables tracing:

```sh
ANTHROPIC_OPEN_TELEMETRY=false
```